**Enabling Bedrock's prompt attacks filter through the gateway**

The prompt attacks filter in an Amazon Bedrock guardrail needs input tags, and the Claude apps gateway can add them. Tagging has a side effect that Bedrock's documentation describes: all filters in the guardrail ignore untagged content in a tagged request. Experiment on a test gateway before changing one that developers use. Then, on Claude Code v2.1.316 or newer, set `input_tagging` in each `bedrock` upstream's `guardrail` block and restart. Differing values keep the gateway from starting.

```yaml
upstreams:
  - provider: bedrock
    region: us-east-1
    auth: {}
    guardrail:
      id: gr-abc123
      version: "1"
      input_tagging: user_messages
```